**Does hiding Claude's thinking save money?**

*We never show reasoning to users. If I change the `display` setting for thinking on the Claude API so the text isn't returned, we stop paying for it, yes?*

No, your cost stays where it was. The thinking `display` value affects what you see of Claude's reasoning, and every value produces an identical bill. Thinking tokens are charged as output tokens whether they are visible or hidden, and `usage.output_tokens` includes all of them. To spend less, change how much thinking happens. A lower effort level makes Claude think less often and more briefly, though hard tasks can lose quality. You can also bound each request with `max_tokens`, a hard limit covering thinking and text combined.